**What levels can "is Claude on" and the session environment come from for a Claude Tag Slack channel in Terraform?**

Both use an identical set of six. In the Anthropic Terraform provider's `anthropic_beta_claude_tag_slack_channel` data source, `enabled` says whether Claude is on, and `environment_id` names the environment or self-hosted runner pool that Claude's sessions run in. Their origins are reported in `sources.enabled` and `sources.environment_id`, and each of these has the same read-only nested attributes:

- `default`
- `slack_channel`
- `slack_default`
- `slack_grid_channel`
- `slack_parent_channel`
- `slack_workspace`

For both settings, the nearest settings level that sets the value decides it.